The knowledge check quiz option in Claude Academy's AI Fluency for Educators course recommends 5-10 questions of varying difficulty, mixing multiple choice, short answer and application types, each connected to specific objectives. The educator asks the AI to help write clear question stems and plausible distractors (wrong answer choices), and creates detailed explanations of why right answers are right and wrong ones are wrong. In the final check, the educator must verify that all answers are correct, look for unintended bias or confusion, ensure an appropriate challenge level, and consider how students might misinterpret questions.